**Checklist: sensitive and untrusted content in `ant` request bodies**

Run through these checks before merging any shell script that sends a stdin body to Anthropic's `ant` CLI for the Claude API.

1. **Does a program generate the body?** Store its output first, then call `ant`, joined by `&&` so that a failed generator means no request:

   ```sh
   body=$(python3 gen.py) && ant ... <<<"$body"
   ```

2. **Does a required field hold a secret?** Then the here-string in check 1 is the wrong tool, since a here-string can land in a temp file. The `auth` field on `beta:vaults:credentials create` (a beta resource) is such a case. Pipe from `printf` instead:

   ```sh
   printf '%s' "$body" | ant beta:vaults:credentials create ...
   ```

   Should `ant` miss this piped body, it stops and nothing is sent.

3. **Can someone else supply text in the body?** In a stdin body, `ant` reads a string beginning with `@` as an `@file` reference and substitutes the contents of the file it names. An outsider's string could therefore cause a local file to be sent. Escape the leading character, which in JSON is written `\\@`.

4. **Is the body a heredoc?** Put quotes around the delimiter so that the shell leaves the text alone. With `<<'YAML'`, the `$5` below stays as typed rather than being expanded:

   ```sh
   ant beta:agents create <<'YAML'
   name: Pricing Agent
   model: claude-opus-5-6
   system: |
     The starter plan costs $5 per seat.
   YAML
   ```

   In a real script, the closing `YAML` sits at the start of its line.